The readiness policy version should be logged with each final report from the Zoom Probe SDK, the probe-sdk skill in the Zoom plugin for Claude advises. The readiness policy holds the `allow`, `warn` and `block` thresholds, and the skill's example of a version label is `policy_version=2026-02`. The stated reason for logging it is so that support can reproduce decisions.